**Reusability of UI state in the email agent demo**

Reusability, as the UI State and Components Specification for the email agent demo in `anthropics/claude-agent-sdk-demos` uses the word, means that the same UI state can power multiple different visualizations. UI state is persistent, structured application data, and components are the React views that render it in chat. Each component's TypeScript template names the state that it uses through `stateId`, and several components can render one state differently.

```typescript
interface ComponentTemplate {
  id: string;
  name: string;
  description?: string;
  stateId: string; // Which UI state this component uses
}
```